Every conference that an event-production company runs gets its own Claude-powered attendee helper and its own small crew. Dozens of finished events have piled up, and nobody remembers which setups are still active or who belongs to each.

Claude Platform workspaces can be handled via API across this whole cycle. A workspace can be created, the existing ones can be listed, and a workspace can be archived. The members of a workspace are managed via API as well. The company's event-planning system could therefore create a workspace when a conference is booked, manage its members as the crew changes, and archive it after the closing session. A list request gives the overview that the team currently lacks.

Workspace creation, listing, archiving and member management via API are documented at `https://platform.claude.com/docs/en/manage-claude/workspaces.md`.